**Checking how far an uploaded Plugin reaches**

An administrator in a Claude Enterprise organization who uploads a Plugin through the Plugins API can see how the served version was classified. A version that declares an MCP server or a CLI is `"remote"`. One that is not remote but declares something such as a hook or settings is `"privileged"`, and the remaining class is `"contained"`. An unclassified version shows `null`. The value appears in the `reach` field of the `BetaPlugin` object returned by `POST /v1/organizations/plugins`.